**Can I use the commit SHA on a marketplace to tell which code our members are running?**

Not reliably. In the Claude Enterprise Plugins API, a plugin marketplace's `last_sync_read_sha` is the commit that the last synchronization read from the repository, such as `9fceb02d0ae598e95dc970b74767f19372d61af8`. It is not necessarily the commit that the served versions came from. For a marketplace that is not synchronized, it is `null`.

To inspect what members are served, read the plugin's `served_version_id` and download that version's files with `GET /v1/organizations/plugins/{plugin_id}/versions/{version}/content`, which returns the stored `.zip` archive and requires the `read:plugins` scope.